Noor keeps the books for a landscaping firm and suspects that a nursery once billed for more shrubs than were ordered. She wants each order on record so bills can be checked against it.

The inventory-planner skill in Anthropic's Small Business plugin handles this in two ways. When QuickBooks or NetSuite is connected, approved purchase orders (POs) go into the ledger. The `ap-processor` skill can then run the three-way match when the bill arrives, comparing what was ordered, what showed up and what was billed.

When neither is connected, Claude is told to keep the POs as files and to tell the owner that those files are the matching record. The skill's reasoning is that a PO nobody can find later cannot catch an overbilling. Either way, Noor has an order record to set beside the nursery's bill.